**Q: Every individual Claude plan has the same five-hour cap, right? I'm comparing Pro, Max, and Ultra for Claude Code.**

No, the limits differ by plan:

- **Pro:** a five-hour session limit and a weekly limit.
- **Max:** a five-hour session limit, a weekly limit, and a separate weekly limit for Fable.
- **Ultra:** a weekly limit and a separate weekly limit for Fable. Verified Ultra accounts have no five-hour session limit.

The exemption from the five-hour session limit applies to Ultra accounts that are verified, and those accounts are still subject to both weekly limits. On all three plans, the limits are shared between the Claude apps and Claude Code.